Developers on Microsoft Foundry, Claude Platform on AWS, Amazon Bedrock (bedrock-runtime included), Claude Models on Google Cloud in either its Anthropic managed or Google managed form, or the Claude API itself can all receive tool input unbuffered through a stable feature. It also carries zero data retention (ZDR) eligibility, subject to restrictions on Covered Models. That feature is fine-grained tool streaming, enabled per tool with `eager_input_streaming`.